# Troubleshooting MCP Enterprise-Managed Authorization

These entries apply to Model Context Protocol (MCP) deployments that use the Enterprise-Managed Authorization extension, where the enterprise identity provider (IdP) decides which MCP servers employees may use.

**Background.** After login, the MCP client holds an ID Token. It exchanges that token at the IdP for an ID-JAG (Identity Assertion JWT Authorization Grant), and the IdP evaluates policy before answering. The client presents the ID-JAG in a token request to the MCP Authorization Server, which validates it and issues an MCP access token. That access token is what the client uses to call the MCP Resource Server.

## An employee signs in but gets an error for one MCP server

**Cause to check:** the employee may lack authorization under the IdP's policy. Before issuing tokens, the IdP weighs group membership, role assignments and conditional access rules. Anyone without authorization gets an appropriate error, and the MCP client is never given a token for a server the employee may not use.

**Where to look:** the IdP keeps a registry of approved MCP servers together with an access policy for each one. Administrators configure both in their existing identity management tools. Confirm that the server is in the registry, then compare its policy with the employee's groups, roles and any conditional access rules.

## A revoked employee can still call an MCP server

**Cause:** this is expected behavior. Revocation makes the IdP stop issuing ID-JAGs for that employee, and it applies to every MCP client. It does not by itself cancel access tokens that were issued earlier.

**What ends the access:** an already issued access token continues to work until it expires or is revoked.